For Claude in Slack, Claude Tag settings are the configuration layer: they control whether Claude is on and how it behaves, with its instructions and its model as two examples. These settings can be changed on Slack channels and on Slack workspaces through the Claude Tag API, a beta open to Claude Enterprise organizations only. With the API, an administrator fits Claude to each team and avoids editing every channel in claude.ai.